**Pre-send checklist for a Claude API latency write-up**

Go through these items before handing over a report on latency work for a Claude API application. The six sections appear in the order listed; the rest of the layout is flexible.

- [ ] **Today's speed** opens the report. It comes from logs, or it reads "not measured yet".
- [ ] **Results** come second. Each before-and-after figure gives its task count and run count, and anything resting on one run is flagged as indicative.
- [ ] **What was assumed** is third. It covers scope, which wait and which percentile, the quality bar, the cost limit, the platform, and where and when the baseline was measured.
- [ ] **Where the time goes** is fourth.
- [ ] **What was tried** is fifth, with each option looked at and what happened with it.
- [ ] **What's left, and the next step** closes the report.

Then check the evidence and the code:

- [ ] Any change acting on the shape of traffic was assessed from the logs.
- [ ] Any limit was assessed by counting on recorded runs.
- [ ] Each change is a separate diff, so a reader can tell one effect from another.
- [ ] Each diff has one tag: *measured* if it was timed and checked on the eval (the project's quality-scored tasks), *quality not checked* if it was timed at most, or *proposed*.
- [ ] Nothing was committed without the go-ahead of the person who asked for the work.

This full report suits findings that need tables. A question is answered in a paragraph, and a single change in a short before-and-after.